**The person who linked to our in-review Linked billing app had to set a cap. Can their company's Admin just go into the Claude Console and remove it?**

No. The cap rules for a Linked billing app (Claude Platform OAuth, in beta) apply to the customer's Admin and Billing members in the Console, the same as they apply to the person who links. The spend cap is the monthly limit on what your app can bill that customer. While the app is in testing, in review, or not approved, removing the cap in the Console isn't possible, and the approval page doesn't offer **Continue without a limit**. Both options exist only while the app is live. At that point, a new customer can continue without a limit, and an existing cap can be removed in the Console.